**The `aud` claim**

`aud` in a Claude Code session token is an array of strings that always includes `anthropic-api`. For sessions in self-hosted environments, a public beta on Team and Enterprise plans, the array also includes your environment ID, which has the form `ccpool_...` and equals the `ccr:pool_id` claim. A verifying service must check for the environment ID and not for `anthropic-api`. That check rejects tokens issued to other organizations' environments.